In the employment-legal plugin of Anthropic's claude-for-legal repository, the `expansion-update` skill gathers news about an international expansion project with one question. Its instruction to Claude is to ask for updates in a single prompt and not to go through the tracker's items one by one. The prompt begins, "Which items have moved since we last looked?" and closes with, "You can also add new items or change due dates."